**Q: After upgrading `anthropic` to 1.x, my Python code that hands an `httpx.Timeout` to the client broke. Nothing else changed. What happened?**

The SDK's HTTP library changed. From version 1.0, the Anthropic Python SDK for the Claude API runs on `httpx2`, and objects created from the `httpx` package no longer work with it. That covers `httpx.Timeout`, `httpx.Client`, transports and limits. Such an object is either rejected or fails at request time, so the problem may surface only when you make a call.

If your code imports the HTTP library directly, change the import:

```python
import httpx2 as httpx
```

With that alias, `httpx.Timeout` in your file refers to `httpx2.Timeout`, the same class as `anthropic.Timeout`.